**Is there a quick test that proves dynamic workflows are really off on a self-hosted Claude Managed Agents server?**

Try to create an agent that asks for them, with this multiagent configuration:

```json
{ "type": "multiagent_20261001", "workflows": { "type": "enabled" } }
```

When dynamic workflows (beta) are turned off, the server answers with a `400` error that includes `this server runs no workflows`. In this test the error is the result you want: it shows that `enabled: false` under `workflows:` in the settings file has been applied. It says nothing about runs that were open earlier, since those continue until they finish or you end each one.